**`credentialKind` in `allowedPluginMarketplaces`**

`credentialKind` selects what Claude Desktop on 3P (third-party deployments) sends when it fetches a plugin marketplace listed in `allowedPluginMarketplaces`. The values are `anonymous`, `userGit` (the user's Git credential), `credentialHelper` (a helper script's output) and `inferenceCredential` (the gateway or bootstrap credential). Nothing is sent when the field is unset. `inferenceCredential` is allowed only when `source` is `url`, and the manifest must then be on the gateway's or bootstrap server's origin.

```json
{
  "source": "url",
  "url": "https://gateway.example.com/marketplace.json",
  "credentialKind": "inferenceCredential"
}
```